**Does `deleted: true` mean that the person's Claude account is gone?**

*Someone left our team last month, and the cost report now marks them `deleted: true`. We only deprovisioned them in our identity provider, so I'm surprised. Did their account get wiped?*

Not necessarily. In the Claude API's beta Get Cost By Dimension endpoint (`GET /v1/organizations/analytics/cost`), a `user_actor` has `deleted: true` in two situations: the account has been deleted, or the user is no longer a member of the organization or its associated organizations. Having a membership removed and being deprovisioned via your identity provider both fall under the second, so your colleague's flag is expected.

The tagged `user_id` stays populated in either situation, which lets you reconcile that person's spend with your own records.